**Three return values from one Claude API moderation call (Python)**

A caller that needs a verdict, the violated categories and a reason can get all three from one request. The prompt goes out as one user message through `client.messages.create` with `model="claude-haiku-4-5-20251001"`, a Haiku model picked to lower cost, and `max_tokens=200`. The first block whose `block.type == "text"` is decoded with `json.loads`. Clean messages yield `[]` for categories and `None` for the explanation. Calling code looks like this:

```python
violation, violated_categories, explanation = moderate_message_with_definitions(
    comment, unsafe_category_definitions
)
if violation:
    print(f"Explanation: {explanation}")
else:
    print("No issues detected.")
```

Anthropic's example function implementing these steps is `moderate_message_with_definitions`.